**When would I find out my key policy is wrong?**

*I hand-edited the KMS key policy for CMEK on Claude Platform on AWS. Is there any point where it gets tested?*

Yes, at the moment you attach the key. On Claude Platform on AWS, attaching a customer-managed encryption key (CMEK) to a workspace exercises the key twice: a single encrypt call and a single decrypt call. A problem in the key policy therefore surfaces at that step, and you may see a KMS access error. If your policy lists workspaces, the one you're attaching should appear in each list: by compartment ID in the `StringEquals` entry and by workspace ARN in any `aws:SourceArn` array.